Pointing a second Anthropic organization at a bucket that the first one already uses is not supported. The first use binds the bucket to a single organization, which means a company adding another organization has to provide another bucket for it. This one-organization binding applies to customer-owned buckets in Enterprise Frontier Safeguards (EFS), Anthropic's beta Zero Data Retention offering for Claude.